**Q: What best practices does Anthropic draw from Austin Lau's experience for non-technical Claude Code users?**

Anthropic's January 2026 article on the growth marketer's workflows lists four. The first is to start with small, repetitive steps, and the second is to let curiosity drive the work. The third is to talk to Claude as if explaining a problem to a colleague. The last is to build on resources that already exist. The article also argues that non-technical employees are already subject matter experts in their own domains: they understand their workflows, feel the friction points and know what they need from an output. In its view, Claude Code lets them fix recurring technical problems themselves.